A grandfather finds the old turning toy with six colors in a drawer, thoroughly scrambled, and his granddaughter wants it put right before she goes home. He has never solved one and needs instructions he can follow move by move.

Cube Solver, a plugin listed in the Claude marketplace, is made for getting a mixed-up 3x3 puzzle cube solved. He can supply the cube's current state in one of two ways that the listing describes: send photos of all six sides, or type out the colors. Claude then makes a sheet on which every turn appears as a numbered picture with an arrow. The sheet also shows how the front of the cube has to look after every five turns, so he can compare his cube with the picture along the way. The plugin's page carries an "Add to Claude" link.